A weather tool that reports hourly forecasts naturally returns a list, yet Model Context Protocol (MCP) tool results once had to be objects. Forcing such a list into an object meant extra nesting, a clash with common REST API patterns, and no way to validate the array response directly against a schema. These drawbacks were the stated motivation for permitting array values in the `structuredContent` result field, a change put forward in SEP-2106, which was created on 2026-01-06.